`strict: true` on a tool definition turns on strict tool use in a Claude Sonnet 5.6 Messages API request. Apply it selectively, to only the tools that need it, such as one you previously forced through `tool_choice`. Three toolsets don't accept the flag at all: the MCP toolset, the computer use toolset and the browser use toolset.